The benefit-practical worker supplied Approach 3 in the sample run of the Claude Cookbook orchestrator-workers tutorial (Python, December 19, 2024), in which an orchestrator LLM delegates subtasks to worker LLMs. Its water bottle copy followed a problem-solution structure. The opening named everyday frustrations, lukewarm coffee among them. After that came short paragraphs under bold headings about temperature retention, durability, convenience and cost savings, with the environmental advantages worked into the text along the way.